**Is there a flag or beta header that brings live thinking summaries to Claude Sonnet 5.6?**

*A teammate swears we just need to opt in somewhere. Our stream sits silent and then the summary lands.*

Your teammate is mistaken, because nothing in the request changes this. Claude Sonnet 5.6 and Claude Opus 5.6 deliver each `thinking` block's summary after the reasoning in that block is over, and no setting makes it stream while Claude is still thinking.

With streaming and `display: "summarized"`, which asks for a summary in place of the raw thinking, these two models produce the pattern you saw: a pause with no text, followed by the summary in `thinking_delta` events. Design the interface around that pause.